**Got a 5xx on page 40 of a Compliance API listing. Start over from page one?**

No. A 5xx, timeout, or network error doesn't advance your position, and a cursor or page token from a successfully returned page remains valid. Resend the same request with the same value.

Long pauses matter on the local session endpoints only. For local session messages, `page` tokens expire 24 hours after the first page of the walk (one pass through the pages); beyond that, restart without `page`. For the local session list, an older token is still accepted, but it is re-evaluated against the current retention boundary and can skip sessions. Complete both kinds of walk within 24 hours.